**Which model and configuration did an archived session's agent have?**

The model ID, such as `claude-opus-5-5`, appears in the response when a Claude Managed Agents session is archived through the beta Archive Session endpoint. It sits in `model.id`, beside `effort`, `inference_geo` and `speed`. Next to `model` are the system prompt (`system`), `tools`, `skills`, `mcp_servers`, `multiagent`, `execution_identity`, `name`, `description`, `type`, `version` and an `id` beginning with `agent_`. All of these settings are grouped under the session's `agent` object.